An ambiguity in a simulation's parameters has a set procedure in the Clinical Trial Forecast skill from anthropics/life-sciences. The simulation-building agent takes the simplest reading that stays faithful to the sheet, then records the decision both in the report's "Implementation choices" table and in `run_log.txt`. Apart from ambiguous points, the instruction is literal implementation. The rule comes from the skill's simulation brief (`prompts/sim_brief.md`), and the authoritative parameter sheet it governs is `params.json`, located in the directory where the deliverables go.